**Q: I'm new to this, so bear with me. My slash command needs a few CLI tools, and I have no idea what strangers will have installed. How do I stop it from breaking halfway through?**

Check for the required tools first. The command-development skill in the plugin-dev plugin (anthropics/claude-plugins-official) shows how in its marketplace-considerations reference, using git, jq and node as the example tools:

```bash
MISSING_DEPS=""

for tool in git jq node; do
  if ! command -v $tool > /dev/null; then
    MISSING_DEPS="$MISSING_DEPS $tool"
  fi
done
```

Each absent tool is appended to `MISSING_DEPS`. The command then tests `[ -n "$MISSING_DEPS" ]`. If the variable is non-empty, the example reports the missing dependencies as an error, lists an installation link for each of the three tools, asks the user to install them and try again, and exits. It continues only when all dependencies are available.